Implicit requests, emotional prioritization, intent versus routing, and issue prioritization are four edge cases in support ticket routing. A team that uses Claude to route tickets can improve its handling of them by giving Claude examples of such edge cases. The list comes from a Claude 3 Haiku answer that the Claude 3.5 Sonnet judge marked correct in the Claude Cookbook's guide to retrieval augmented generation (RAG), published July 2, 2024.